**Our managed settings deny `Read(./.env)`. I assumed adding `Read(!.env)` to the project's deny list would override that in Claude Code, like a later line in `.gitignore`. It doesn't. Bug?**

That's the intended behavior. A deny or ask pattern starting with `!` is a negation that exempts paths from earlier rules, but its reach in Claude Code stops at the source where it is written. A `Read(!.env)` in project settings leaves a `Read(./.env)` deny from managed settings fully in force, and the same holds for a deny in any other settings file. Passing `Read(!.env)` through the `--disallowedTools` flag doesn't cancel it either.

For a negation to take effect, it has to come from the same source as the `path` or `./path` rule it modifies and be listed after that rule.